**Q: My understanding is that Anthropic wants models doing the paperwork in an incident while people still decide on containment. Is that right?**

That's right. Anthropic's post "Preparing your security program for AI-accelerated offense" splits the work of an active incident in two. Models should be taking notes, capturing artifacts, pursuing parallel investigation tracks, and drafting the postmortem and root-cause analysis. Humans should be making the containment calls, the disclosure calls and the customer-comms calls. The principle Anthropic gives for the split is that human decision speed during an incident should never be rate-limited by tasks better handed to an AI, such as evidence collection or write-ups.